@-mentioned PDFs, meaning PDF files referenced in a Claude Code prompt with an `@` file mention, were handled more economically starting with version 2.1.299 on October 14, 2026. Claude Code stopped keeping their bytes in the session transcript. The release listed this as an improvement to both memory use and disk use.